The `diagnostics` object turns on cache diagnostics for Claude API requests and belongs on every request in the loop. The first request sends a null reference:

```json
{"diagnostics": {"previous_message_id": null}}
```

Each later request sets `previous_message_id` to the previous response's `id`. The response returns its own `diagnostics` object, naming where the two requests diverged, so a prompt cache-breaker is found with no payload logging. Not every platform offers it; on the others, diff the request payloads.